Claude Sonnet 5.6, Claude Sonnet 5.5, Claude Sonnet 5 and Claude Haiku 5.5 reject non-default values of the sampling parameters `temperature`, `top_p` and `top_k`. This model-level rule matters on Claude API version `2023-06-01`, where acceptance varies by model; version `2026-10-21` rejects all three on every model. Code upgraded to the `anthropic` Python SDK 1.x that pins one of these four models cannot keep a custom sampling value and should drop the parameter.